**Investigation log: three unreadable messages on Claude Platform on AWS**

An analyst is working on one Safety Case through the Safety Cases API. The workspace has a customer-managed key, a safety data bucket that it started using recently, and a Case bucket. Three flagged messages can't be read.

**Message A: 503 on every attempt.** The analyst checks the customer-managed key, which is the first step for a repeating 503 when a workspace has such a key, and finds no fault. The send date is earlier than the day the workspace started using its safety data bucket. On Claude Platform on AWS, such a message can keep returning 503, so the analyst turns to other evidence.

**Message B: a lasting 404.** On this platform, and on Claude Models on Google Cloud (Anthropic managed), the candidates include expiry or removal of the flag, absence from every Safety Case, use of a user profile, a send date before the safety data bucket or before message reads reached the platform, and a missing stored copy. B was sent with a user profile.

**Message C: no text.** `details.content` is `null`, and so is `details.model`. The field `details.content_unavailable_reason.type` holds `not_captured`, meaning that no copy was stored. The other value, `stored_copy_unavailable`, would mean that Anthropic can't return the stored copy. A message without a stored copy could also have returned 404. The analyst looks up C's message ID in the team's own logs.

**Fallback.** For A and B, the analyst opens the Safety Case file, reads `transcripts[].object_key`, and looks for each Transcript in the Case bucket. A has one. B has none, so the logs cover it.

The 7-day period for responding to the Safety Case still applies, and the analyst responds within it.